**Role permissions for running Claude Science on a member's own machine**

How many permissions a custom role needs depends on the way code runs on the member's computer. Running it directly on a Mac, Windows PC, or Linux computer calls for four: **Claude Code remote control**, **Claude Code cloud sessions**, **Claude Code**, and **Local code execution**. The ordinary own-computer option calls for just the last of these. Both lists are for Enterprise organizations with custom roles, where each role that needs Claude Science gets the permissions turned on.